Sofia, a cloud administrator, is building an inventory of AWS identifiers. She spots an ARN field in a list of agent sessions and nearly files it under IAM roles. That would be the wrong category. In the response from `GET /anthropic/v1/sessions`, the beta List Sessions endpoint for Claude Managed Agents on Amazon Bedrock, `resource_arn` is the ARN of the session itself and does not refer to an IAM role. The value never changes, so whatever she records today will still match that session later. It is a string of up to 512 characters.

Her inventory must also handle gaps, because a session that was created without an ARN reports null:

```json
"resource_arn": null
```

For those rows she can use the session's `id`, which uniquely identifies it.